**`evals/golden.jsonl` as the main metric in the support-desk as-tool run**

`evals/golden.jsonl`, run with `evals/run_eval.py`, is the end-to-end eval in the support-desk example of Anthropic's single-agent-loop-kit repository. The plan for the as-tool example run (`examples/support-desk/example-run/as-tool/plan/PLAN.md`, audit date 2026-10-09) made task completion on it the main metric, because the person asked to reuse the eval already there. At that time it held 17 tasks, each sent through `app.new_conversation` and graded on the backend's action log and on what the customer was told. Tags marked each subagent's slice, and t13 to t17 were break checks.